**Real City Map Design for Minecraft: An Overview**

Real City Map Design for Minecraft is a plugin that appears on the Claude marketplace. Its maker is Pagespool. The listing opens with the line "Walk down your own street in Minecraft" and explains the idea in one step: a user names a town, and the result is a Minecraft world containing that town's real streets, houses and hills. This account of what the plugin produces is the listing's own claim.

A disclaimer sits directly after that description. According to the listing, the plugin is not an official Minecraft product, and it is neither approved by nor associated with Mojang or Microsoft.

On the marketplace, the plugin carries the developer tier labeled Verified. The marketplace explains the label this way: "Verified plugins come from developers whose identity Anthropic has verified." The tier therefore describes a check that Anthropic made on who the developer is.

Two components are listed under the heading "What's included":

- **Pagespool for Arnis**, which connects to `api.pagespool.com`.
- **`real-city-map-design-for-minecraft`**, whose name matches the name of the plugin as a whole.

Several organizations are named in the listing, each in a different role. Pagespool made the plugin. Anthropic verified the developer's identity. Mojang and Microsoft are mentioned in the statement that they have not approved the plugin and are not associated with it.